The `inference_geo` parameter, which sets where inference runs for a request, has a model requirement on Claude Platform on AWS: it is supported on Claude 4.6 and later models. Including it in a request to an earlier model returns a 400 error. Claude Opus 4.6 and Claude Sonnet 4.6 meet the cutoff, while Claude Haiku 4.5 comes before it.